Sometimes only the developer's application can supply the answer to a tool call, for example a lookup that the app itself performs. Neither the prebuilt toolset nor an MCP server for a third-party service covers that in Claude Managed Agents. The developer keeps the handler code in the app and tells the agent what the tool is called, what it does and what input it accepts. That definition of name, description and input schema is a custom tool.